**My code sets `tool_choice` to `any` so that Claude always calls a tool. After switching to Claude Sonnet 5.5, I get a 400 error. Why?**

Some models reject a forced tool call. In the Messages API, setting `tool_choice` to `any` or to `tool` forces a call, and as of October 2026 that returns a 400 error on Claude Opus 5.5, Claude Sonnet 5.5, Claude Fable 5.1 and Claude Mythos 5.1.

On those four models, leave `tool_choice` on `auto`, which is its default. Keep this in mind when adopting strict tool use, the `strict: true` flag that makes tool input match your schema, because forcing the call with `any` or `tool` isn't available on these models.